**Study notes: three number patterns behind the standard Claude API rate limits**

The Messages API limits requests (RPM), input tokens (ITPM) and output tokens (OTPM) per minute. The standard figures follow three patterns, each listed in Start, Build, Scale order. In all three, OTPM is one fifth of ITPM.

**Pattern 1: higher RPM, larger token limits.** RPM is 4,000, 10,000, 13,000. ITPM is 2,000,000, 5,000,000, 10,000,000. OTPM is 400,000, 1,000,000, 2,000,000. Claude Opus 5.6 and Opus 5.5 share one such set, Claude Sonnet 5.6 and Sonnet 5.5 share another, and Claude Haiku 5.5 has a third.

**Pattern 2: lower RPM, same token limits.** RPM is 1,000, 5,000, 10,000, while ITPM (2,000,000, 5,000,000, 10,000,000) and OTPM (400,000, 1,000,000, 2,000,000) match pattern 1. Claude Opus 5, Claude Sonnet 5, Claude Sonnet 4.6 and Claude Haiku 4.5 each have a separate set. So does Claude Opus 4.x, a single group made up of Opus 4.8, Opus 4.7, Opus 4.6 and Opus 4.5, the last of which is deprecated on the Claude API.

**Pattern 3: higher RPM, smaller token limits.** RPM is 4,000, 10,000, 13,000. ITPM is 500,000, 1,500,000, 4,000,000. OTPM is 100,000, 300,000, 800,000. Claude Fable 5.2 has one set; Claude Fable 5.1 and Fable 5 share a second.

**Outside the Fable sets.** Claude Mythos 5.2, Mythos 5.1 and Mythos 5 share their own limits.

**Beyond Scale.** Higher limits fall under the Custom tier, reached by contacting sales through the Claude Console's Rate limits page. Organizations on Claude Models on Google Cloud (Anthropic managed) or Claude Platform on AWS use **Request higher limits** there, when it is shown.